After her company bought a small design studio, Adaeze was told that the studio's Claude organization would be brought under the company's parent organization. She has onboarding tasks waiting on that step and keeps messaging IT to ask whether it has happened.

The Claude Compliance API records the moment. Its activity feed includes the type `parent_organization_child_attached`, logged when an organization is attached to a parent organization. Two fields identify the parties: `attached_organization_uuid` holds the UUID of the organization that was attached, and `parent_organization_id` names the parent it joined, for example "parent_org_01HX...".

A request filtered to this type returns only attachments:

```
GET /v1/compliance/activities?activity_types[]=parent_organization_child_attached
```

Adaeze, or a script working for her, looks for an event whose `attached_organization_uuid` equals the studio's UUID. The results are paginated, so the search continues until `has_more` is `false`.